**Estimated token count versus thinking titles (Claude API streaming, beta)**

The estimated token count and thinking titles answer different questions while Claude thinks in a stream. The count, which is streamed, indicates progress. Titles indicate what Claude is working on, and they are requested in place of summaries by setting `display` in `thinking`:

```json
{ "thinking": { "display": "titles" } }
```

Both features are in beta. Titles reach streaming requests only, and a block may come without one.